**Why gitignored files are missing from @-mention suggestions**

When a file that matches a `.gitignore` pattern doesn't come up among the @-mention suggestions for workspace-relative paths in the Claude Code VS Code extension, a default is at work. The same option keeps text selected in such files out of chat panel messages, provided VS Code's `search.useIgnoreFiles` is also enabled. That selection filtering doesn't extend to the Claude Code CLI running in the integrated terminal. The option is `claudeCode.respectGitIgnore`, and it starts out as `true`.